A team building a data migration tool runs the Claude Agent SDK inside a Claude Managed Agents cloud sandbox with `limited` networking (beta, header `managed-agents-2026-04-01`). One developer has started a wrapper that watches for a particular rejection and resends the request by hand. The rejection is the 400 error for Messages API requests that redeem a fallback credit, whose message includes `cannot be redeemed from a sandbox with restricted network access; retry without it`.

The wrapper is unnecessary for this setup. The Claude Agent SDK retries without the fallback credit automatically after that error, and Claude Code does the same. For code in the sandbox that sends Messages API requests directly, the options are to retry without the credit after the 400 or to move the call out of the sandbox.